**Manager sign-off before a refund tool executes**

*Our support agent on the Claude API has an `issue_refund` tool. A manager must approve each call. We have services in several languages, all on the tool runner. What's recommended?*

The manual agentic loop, where your own code calls the API and executes tools, is the recommended approach for human-in-the-loop approval. The SDK tool runner (beta) covers many control needs, and approval is the exception.

If moving off the runner isn't practical, place the check inside the tool's run function. Ask the manager there, and on a refusal return a "user declined" result instead of issuing the refund. That pattern works in every SDK, unlike denying a call from the loop, which fails in Python, C#, and Go.